What matters in storing Claude app eval results is that a case's grade, cost, `usage` and complete transcript all come from one model call. Any existing layout meeting that condition can be kept. A project with no layout yet writes its first run to the default, `.claude/hillclimb/<flow>/baseline/`, with the evaluated flow's name in place of `<flow>`. Later runs of the hillclimb loop then sit beside it as `v1/`, `v2/` and onward.